**Lecture notes: who decides that an agent's work is finished?**

An agent asked to produce a spreadsheet or a report has to stop at some point. Claude Managed Agents (beta) settles when through a feature called an *outcome*, which separates three roles.

1. **The developer** defines "done". The definition is a *rubric*: a Markdown document of explicit criteria, each of which can be graded without reference to the others. "CSV has a numeric `price` column" qualifies; "data looks good" does not. The rubric is mandatory on every `user.define_outcome` event, and an outcome placed in a session's `initial_events` without one causes the create call to be rejected with a 400.
2. **The agent** builds the artifact and revises it.
3. **The grader** scores it. This is a separate component with an independent context window, so the verdict does not come from the agent that did the work. After each iteration it checks the artifact against the rubric and returns the gaps, criterion by criterion, to the agent.

The harness connects these roles in a cycle of iterate, grade, revise. The cycle ends when the artifact meets the rubric, when the iteration cap is reached, or when the run is interrupted.

That cap is the optional integer `max_iterations`. Leaving it out gives 3 iterations, and no value above 20 is allowed.

*Point for discussion:* because the grader scores each criterion independently, vague criteria produce noisy loops. With a default of only 3 iterations, consider how much of that allowance an ungradeable criterion could use up.